**Full steps for updating Claude for Android by hand**

*Question:* Need the exact taps to manually update Claude on Android. Latest features aren't there.

*Answer:* It takes five steps, all in the Google Play Store app:

1. Open the Google Play Store app.
2. Tap the profile icon at the top right.
3. Tap "Manage apps & device."
4. Under Updates available, tap "See details."
5. Tap "Update" next to Claude for Android.

These are Google's instructions for a manual update, and missing recent features in Claude for Android is the situation in which you may need them.